**Q: Quick check: with AskUserQuestion I should stick to four options per question and four questions per call at most?**

That's right. For Claude Code slash commands, the interactive-commands reference in the plugin-dev plugin's command-development skill recommends 2-4 options for each question and 1-4 questions in each call to AskUserQuestion, the tool that asks the user to pick among choices. Note the lower bounds as well: a question should offer at least two options, while a call can carry a single question. The limit on options is there to avoid overwhelming the user with choices. You don't need to spend one of them on a free-text escape, because an "Other" choice for custom input is provided automatically.